A medical monitor wants site staff to look up any serious side effect quickly and see what to do about it. For interventions that need dose modifications, the clinical-trial-protocol skill in Anthropic's anthropics/healthcare repository tells Claude to generate 3-5 dose modification tables in protocol Section 6.2, one per major toxicity category relevant to the intervention. It supplies templates for hematologic, hepatic, renal and intervention-specific toxicity. The hematologic, hepatic and renal tables share one layout: toxicity, CTCAE grade (a severity grade for adverse events), action, hold until, dose level on restart, and discontinuation criteria. In the renal table, the grade column can instead hold CrCl, creatinine clearance. Each row therefore pairs a finding with the action, the condition for resuming, the restart dose and the point at which treatment stops for good.